Before emailing a report to a client, a freelance researcher asks whether her chats with Claude are tucked inside the file. They are not. Apart from the edits she requested, Claude for M365 writes only a few add-in settings into a document. In Excel, PowerPoint, and Word these are `claude.fileId`, a random identifier for recognizing the file, and `Office.AutoShowTaskpaneWithDocument`, which asks Office to open the Claude pane. Claude for Word can add `claude.trackingSwitchedOn` when it turns Track Changes on to apply suggestions.

None of these values holds user information or conversation content. Office does store them in the file together with a reference to the add-in, so they travel with a shared document, and her client's copy shows that the add-in was used with it.